**Claude Code 2.1.340 on Windows**

Claude Code 2.1.340 brought Windows users a change in how Bash commands treat backslashes, aligning the handling with Git Bash. The changelog advises checking skills and instructions for commands that contain two backslashes in a row. The release also improved memory use on Windows, by about a quarter for each session.